Generic help articles, lists of steps to follow, and AI-powered tools that "feel impersonal and put the burden on the customer to do all the work" were the shortcomings one executive saw in automated customer support. He said his company spotted an opportunity to create something that "truly acts like a skilled support agent," grasping each person's specific situation and handling everything for them. The speaker was Ashwin Sreenivas, co-founder and CTO of Decagon, which builds support agents with Claude, quoted in Anthropic's case study on the company.